Each hotel in a small chain gets its own variation of a weekly-report agent, adjusted when the job starts. The lead picked up the adjusted settings, and so did the copies it made of itself. The review-summarizing helper behaved exactly as before.

That is how Claude Managed Agents (beta) scopes overrides. A session created with `agent_with_overrides`, which changes agent configuration for one session, applies those changes to the coordinator and to its `self` copies, the ones allowed by the `{"type": "self"}` roster entry. Roster agents referenced by ID always use their own as-created configuration, and overrides do not propagate to them.

For per-hotel behavior, the developer can route the work to a `self` copy, which carries the overrides. The alternative is to have the coordinator put the hotel's details in the task it sends the summarizer, since subagents see none of the coordinator's conversation.